# Building Software Now and Next: Scott Wu's Comparison

Scott Wu is CEO of Cognition, the maker of the AI software engineer Devin. When Anthropic asked in a Q&A what he was most excited about, he contrasted how his own engineers worked at the time with the way he expected software to be built soon. The first picture is his report on Cognition; the second is his forecast.

**What Wu reported about Cognition at the time**

- The company's engineers had stopped typing code: "Right now, our engineers at Cognition don't type code anymore."
- Instead, he said, a person can give instructions and prompts to agents and have the agents go do the work.

**What Wu predicted**

- Although he said he loves typing code, he did not think people would need to do it for all that much longer.
- He expected a quick move toward a world where people work with specs and diagrams of the product they want.
- In that world, he said, "English can be the source of truth of how we build software."
- The consequence he found exciting was that far more people would get the chance to build software of their own.

**The image he used for the shift**

Wu borrowed a line from Walden Yan, Cognition's co-founder and CPO, which draws on two modes of the game Minecraft: for so long everyone has been living in survival mode, and pretty soon they will be in creative mode. He added that it really feels like "the golden age of software engineering."